**Q: I've drafted my questions and answers for an MCP server evaluation. How do I confirm the answers I wrote down are actually right?**

You solve the questions yourself. The verification process in the MCP Server Evaluation Guide, from Anthropic's mcp-builder skill, starts after the evaluations are created: the author first examines the XML file to understand its schema. Next, the author loads each task instruction and works it through with the MCP server and its tools, which identifies the correct answer by direct attempt. The correct answers are then accumulated, and wherever the file holds an incorrect answer, it is replaced with the one found by solving the task.